**Which of an observatory's tools can run in the background?**

An astronomy club's observing assistant on the Claude Messages API has several kinds of tools. The club's own telescope-exposure tool takes many minutes. The assistant also uses a server tool, reaches a star catalog through the MCP connector, and uses programmatic tool calling, where Claude's code makes tool calls. The developer would like all of them to run in the background.

Async tools let a call keep running and deliver its result later, which suits the telescope exposure. Server tools, the MCP connector and programmatic tool calling are supported alongside async tools, with limits: their own calls can't be async.

So all of these tools can share the same requests, and the developer makes only the exposure tool async. Server tool calls, catalog calls through the MCP connector and programmatic calls stay non-async.